Suppose a Claude Code session worked in a git worktree under `.claude/worktrees/`, and that directory was later removed. Resuming the conversation interactively needs no repair on your part: Claude Code carries on in whichever directory is current, now with no isolation, and clears the session's binding to the missing worktree (unless transcript writes are suppressed, which prevents the clear). The message that announces this outcome begins with `Your worktree <path> no longer exists`.